**Storage events: multi-organization failures and the default workspace's key**

`external_storage.failed` and `external_storage.recovered`, Claude API organization webhook events (beta) about customer-owned storage buckets, can go missing in two broad cases. If buckets at several organizations, yours included, start failing on the same day, you might miss both events and Anthropic's emails; the bucket's `status.healthy` is usually `false`. If your default workspace's encryption key fails, and it encrypts the endpoint's name, description, or signing secret, you might miss every event until the key works again; `status.healthy` stays up to date.